`validate-readonly-query.sh`, the hook script of the Claude Code `db-reader` subagent, treats unreadable input and a missing command differently. If `jq` can't read the hook input, the script writes "Blocked: can't read hook input" to stderr and exits 2, which blocks the call. If the command is simply absent, it becomes an empty string and the script exits 0:

```bash
COMMAND=$(echo "$INPUT" | jq -er '.tool_input.command // ""') || { echo "Blocked: can't read hook input" >&2; exit 2; }
if [ -z "$COMMAND" ]; then
  exit 0
fi
```

`INPUT` holds the JSON read from stdin.